**Newbie here. My parser expected `cache_creation` to be a number and got an object with "5m" and "1h" keys. What am I looking at?**

Those keys are cache lifetimes. In the `usage` of a Claude Managed Agents (beta) session, cache-creation tokens are broken down by how long the cache entry lives:

```json
"cache_creation": {
  "ephemeral_5m_input_tokens": 2000,
  "ephemeral_1h_input_tokens": 0
}
```

`ephemeral_5m_input_tokens` covers the 5-minute lifetime and `ephemeral_1h_input_tokens` covers the 1-hour lifetime. The default TTL (time to live) for cache entries is 5 minutes. When turns follow each other within that window, they benefit from cache reads, which reduce per-token cost. Those reads are reported separately, in `cache_read_input_tokens`.